Skills, in Anthropic's AI-native SDLC playbook, are how an organization makes its institutional knowledge operational. A skill is a set of written instructions for Claude, and the playbook describes those instructions as explicit, version-controlled, applied broadly, and updated centrally when policy changes. It gives a rule of thumb for deciding when one is warranted: write a skill for institutional knowledge that must be applied consistently, and don't write one for components that belong in CLAUDE.md (the repo's context file) or in a prompt.